**How a critique page arrives with its suggestions already filled in**

For a review page about one particular document, the text and the feedback on it are both placed inside the HTML itself. Getting there starts with reading the document. Analysis then produces suggestions, each with a specific line reference, clear and actionable wording, and a category tag. Finally the suggestions array is embedded alongside the document content. This pre-population procedure is laid out in the document-critique template, part of the playground plugin in Anthropic's claude-plugins-official repository.